# How to Start a Project with the Rust SDK for the Claude API

These steps cover the first decisions in using Anthropic's Rust SDK for the Claude API, a library for building with Claude in Rust.

**Step 1: Install the SDK.** It is distributed through crates.io, the Rust package registry. Add it to a project with one command:

```
cargo add anthropic
```

The name to remember is `anthropic`, which is the argument passed to `cargo add`.

**Step 2: Confirm that your platform is supported.** The Rust SDK works with each of the following:

1. The Claude API
2. Amazon Bedrock
3. Claude Platform on AWS
4. Claude Models on Google Cloud, in both the Anthropic managed and the Google managed forms
5. Microsoft Foundry

Amazon Bedrock and Claude Platform on AWS are listed as separate entries, and the SDK works with both.

**Step 3: Plan for upgrades.** The Rust SDK is in public beta. Anthropic warns that minor releases before version 1.0 may include breaking changes, meaning changes that can require edits to code that worked with an earlier release. Treat a move from one minor release to the next as something that may need changes in your own project, for as long as the version number stays below 1.0.